**Q: My report has one "person" column per cloud session. Which Claude Compliance API field should fill it?**

It depends on who owns the session, so read two fields. For a user-owned remote session, take the person from `user`; `started_by_user` is `null` on those. For an agent-owned session, where `agent_id` is set and `user` is `null`, read `started_by_user`, which identifies the human who started the session when one is recorded.

```python
# Python
person = session["user"] or session["started_by_user"]  # can be None
```

Make the column nullable. When no human starter was recorded, which can happen on Claude Tag sessions, `started_by_user` is `null` too and neither field names a person. The remote session endpoints are available only to Claude Enterprise organizations.